**Locating the thinking count in a Claude API `usage` object**

*`usage.thinking_tokens` is undefined. Wrong path?*

Yes, the field sits one level deeper, at `usage.output_tokens_details.thinking_tokens`:

```json
{
  "usage": {
    "input_tokens": 64,
    "output_tokens": 505,
    "output_tokens_details": {
      "thinking_tokens": 163
    }
  }
}
```

In this Claude API response, 505 output tokens are billed, and 163 of those 505 went to thinking, the reasoning Claude did before answering. If you stream the response, check your timing as well as your path: `output_tokens_details` comes only with the final `message_delta` event, so code that looks for it earlier in the stream won't find it.